Newly hired as head of IT at a furniture manufacturer, Owen inherits a Claude organization and no handover notes. He wants to find the moment the company first signed up for its paid business plan.

The type to look for in the Claude Compliance API activity feed is `subscription_started`, which records that a new subscription was created, either Team or Enterprise. He filters for it like this:

```
GET /v1/compliance/activities?activity_types[]=subscription_started
```

The activity includes an `actor`, an optional `created_at`, and optional, nullable `plan_type` (for example team or enterprise), `billing_interval` and `seat_count` fields. It marks the creation of a subscription only. Renewals are recorded as `subscription_renewed`, and plan upgrades such as Team to Enterprise are recorded as `subscription_upgraded`, so Owen would filter for those types to follow later changes.